Halfway through a long afternoon of work with Claude in Slack, a data engineer named Wei sees that Claude lost its connection. By then Claude had opened one pull request, posted a schema proposal in the thread, and started a migration script that it hadn't pushed. Wei wants to know what is gone.

After a disconnect in Claude Tag, meaning the sandbox machine running the thread's session stopped partway through a turn, the thread's conversation stays intact. So does work that Claude pushed to a branch, opened as a pull request, or posted into the thread. Wei's pull request and schema proposal are safe. The migration script is the item at risk, because files and drafts that existed only on the stopped machine may not carry over to a fresh one. Wei should check for the script and ask Claude to redo it if it's missing.